Claude for Word activity is not included in Enterprise audit logs. The Compliance API is a separate feature from audit logs, and it does cover the Word add-in: for Enterprise organizations that have the Compliance API enabled, Claude for Word sessions are included in it. No additional setup is required for this coverage, and the same Compliance Access Keys apply.